**Claude apps gateway spend limits for a two-team developer**

The gateway's own spend limits do not split by team model id. In Claude apps gateway, a developer who can bill two teams has a single running total and a single cap for each period, no matter which team's id a Claude Code session uses. By default the cap that applies is the lowest among the caps of the groups the developer belongs to.